**Archiving a Workspace with a gcloud access token**

A gcloud application-default access token, placed after `Bearer` in the `Authorization` header, authenticates the following curl request. The URL takes the project from `$ANTHROPIC_GOOGLE_CLOUD_PROJECT` and the Workspace to archive from `$WORKSPACE_ID`:

```bash
curl https://claude.googleapis.com/v1/projects/$ANTHROPIC_GOOGLE_CLOUD_PROJECT/locations/global/claudeOrganization/invoke/v1/organizations/workspaces/$WORKSPACE_ID/archive \
    -X POST \
    -H 'Content-Length: 0' \
    -H 'anthropic-version: 2026-10-21' \
    -H "Authorization: Bearer $(gcloud auth application-default print-access-token)"
```

`Content-Length: 0` marks the POST as empty. The command is the Google Cloud (Anthropic managed) form of Claude's Archive Workspace endpoint.